A game studio has an internal tool that drafts quest dialogue with Claude. Filling in Anthropic's approval form, the developer reaches a question about who handles security and considers naming an outside contractor who answers only during office hours from the contractor's own email address.

That choice fails two requirements of the Enterprise Frontier Safeguards (EFS, in beta) application. The security contact must be reachable 24/7, so office-hours coverage isn't enough. On Claude Platform, the contact also has to be on the applying company's email domain, which rules out an address at the contractor's firm.

The developer should ask the studio's security team for a contact who can be reached at any hour and who uses the studio's domain, and should ask early, before starting the application in the Verification Portal, Anthropic's site for applying to programs.